**`setTracerProvider` and `setPropagators` as a pair**

`setTracerProvider` and `setPropagators` are the two setters called on `OpenTelemetrySdk.builder()` in a global OpenTelemetry setup for the Anthropic Java SDK. The first receives the `SdkTracerProvider` built earlier. The second receives the W3C trace context propagator, wrapped by `ContextPropagators.create(...)`. That second call is written out explicitly since OpenTelemetry for Java, when built in code, does not register a propagator.

```java
OpenTelemetrySdk.builder()
    .setTracerProvider(tracerProvider)
    .setPropagators(ContextPropagators.create(W3CTraceContextPropagator.getInstance()))
    .buildAndRegisterGlobal();
```